**Why did MCP sampling need a whole proposal for tool calling? Couldn't servers already do it?**

Not natively. When SEP-1577 ("Sampling With Tools") was created on 2025-09-30, sampling in the Model Context Protocol, the feature through which a server requests a model completion from the client, had no support for tool calling. Server authors were left with two poor options. They could imitate tool calls through complex prompting and their own parsing of the model's output, or they could stick to simpler, non-agentic requests. The proposal described tool calling as a cornerstone of modern agentic behaviour and argued that real support could unlock many novel use cases in the MCP ecosystem. That gap was its motivation for adding `tools` and `toolChoice` to `sampling/createMessage`.